**How to install the FHIR Developer agent skill in Claude Code**

Installation takes two slash commands, entered in Claude Code in a fixed order. The FHIR Developer agent skill ships as a plugin named `fhir-developer`, and that plugin lives in a plugin marketplace named `healthcare`. The marketplace has to be added first, and the plugin is installed from it afterward.

**Step 1. Add the marketplace.** The `healthcare` marketplace is added from `anthropics/healthcare`:

```
/plugin marketplace add anthropics/healthcare
```

**Step 2. Install the plugin.** The install command names the plugin, then an `@` sign, then the marketplace:

```
/plugin install fhir-developer@healthcare
```

Note the difference between the two arguments. The first command takes `anthropics/healthcare`, the location that the marketplace is added from. The second takes `fhir-developer@healthcare`, which combines the plugin name with the marketplace name.

**What the installation gives you.** The skill equips Claude Code with specialized knowledge of HL7 FHIR R4, the standard for exchanging healthcare data. It is meant for healthcare software developers and integrators whose work involves building FHIR-compliant REST APIs, converting healthcare data to FHIR format, or implementing clinical data validation, and who want to do that work without writing the code from scratch.